**Why does our async tools code have a special branch for Claude Haiku 5.5 that makes two requests instead of one? Looks wasteful, and I'd like to delete it.**

Keep it. The branch covers the case where Claude has ended its turn, a late result (the delayed output of a call first answered as `running`) is ready, and the user has also written something. The usual approach on the Claude API is one message with the result before the user's text. Claude Haiku 5.5 disregards a late result more often when the user's text is in the same message. For that model the order is: send the result in its own request, receive Claude's response, and then send the user's text.